**I installed Claude Desktop on a test laptop and it's going to claude.ai instead of our agency's Claude for Government. Did I do something wrong?**

That is the expected starting state. A fresh install of Claude Desktop connects to claude.ai. What redirects it is the bootstrap address, a setting that points the app at Claude for Government.

For a single test machine, you enter the bootstrap address in the app's Configure Third-Party Inference window. For a fleet, you deliver it as device policy. You don't have to enter your agency's other settings by hand on the test laptop, because they arrive when the user signs in.